One afternoon a farm-equipment rental app adds a mapping provider that expects its key in a header named `X-Map-Key`. The developer puts that one name in the server config. The mapping calls work, but an older integration that authenticates through the `Authorization` header stops getting its credential.

The setting involved is `egress.swap_header_names` (environment variable `CMA_EGRESS__SWAP_HEADER_NAMES`) in self-hosted Claude Managed Agents. It names the request headers in which the egress gateway, the proxy that sandboxes use to reach public hosts, can put a credential's value. Its default is `Authorization`.

A custom list replaces that default and doesn't extend it. With only `X-Map-Key` listed, the gateway could no longer fill in `Authorization`. The fix is to list both `Authorization` and `X-Map-Key`, then restart the server. Like the other `egress.*` settings, this one requires `egress.gateway_enabled: true`, or the server doesn't start.